**Let this project and other projects message each other** is a setting in the General section of a Claude project's **Project settings**, on by default. It governs messaging in both directions: whether the project can send messages to your other projects, and whether it can receive messages from them. A project is an ongoing conversation in which Claude starts a thread for each task, and the feature is in public beta on Pro, Max, Ultra, Team, and Enterprise plans.